Priya, a freelance translator, uses several AI assistants during the week and wishes they shared one memory that belonged to her rather than to any single app. She wonders whether anything in the Claude marketplace addresses this.

Vertiso Memory is a plugin listed in the Claude marketplace on claude.com. Its listing describes it as a portable, user-owned memory layer for AI agents, and its tagline reads "Portable, durable memory for every AI agent you use." A memory layer, in this sense, is a store where an assistant can capture and recall facts, decisions, preferences and project context. The listing's word "portable" matches Priya's wish to carry that memory across the tools she uses, and "user-owned" matches her wish to keep it as her own. The marketplace page offers an "Add to Claude" button.